The director of a logistics company creates a Claude organization for her staff in November 2026. She wants to know whether Claude will remember things between conversations for employees from the start, and whether she has a say.

An update to Anthropic's August 25, 2026 memory announcement covers her case. Claude's memory is on by default for members of most Team and Enterprise organizations created on or after October 31, 2026 (Pacific Time). There is one exception at the member level: if a member previously turned memory off using the same account, it stays off. Nothing changes for organizations created before that date. As an owner, she can still turn memory off for the whole organization in Organization settings.